How does an application get Claude to resume after Anthropic's server-side tool loop has hit its iteration cap? It submits the conversation to the Claude API once more, with the interrupted response included. Having that response in the conversation lets the model carry on where it left off. The case to watch for is a response to a request using server-executed tools (those Anthropic runs, like `web_fetch`) whose `stop_reason` is `"pause_turn"` rather than `"end_turn"`.